Field engineers at a utility on an Enterprise plan want Claude's tasks to keep running after they close their laptops and drive to a site. Their owner, Nadia, flipped one switch in the settings, yet the engineers report that nothing has changed.

They need Claude Cowork in the cloud, which runs sessions on Anthropic's infrastructure. On Enterprise plans it is off by default, and enabling it takes two steps:

1. An owner turns on "Run Cowork in the cloud" in Organization settings > Cowork.
2. The owner grants the Cowork in the cloud capability to a group with custom roles.

Nadia finished the first step and still has to grant the capability to the engineers' group. One exception applies: with the HIPAA configuration applied to Claude Code (local mode) and Cowork (local mode), Cowork in the cloud isn't available, and no setting turns it on.